A warehouse systems admin has a powerful API key for the dispatch service. She wants its limits in place before any channel can use it, but a Claude Tag custom connector for a new host, added from the **Claude's connectors** tab, is on in every workspace and channel once saved.

A new bundle solves the ordering problem, because a connector added to a bundle reaches only the places where that bundle applies. The sequence is:

1. Add the custom connector to a new bundle: on the bundle's page, under **What's in it**, click **Add**, choose **Connector**, and select **Custom connector**.
2. Select **Edit** from the menu on the connector's row under **What's in it**, and narrow the credential.
3. Add the bundle's places last.